**Q: We serve a lot of customers on Enterprise Frontier Safeguards. Can I look up registered buckets for several of them at once, and is there a cap?**

Yes, and the cap is 10. The Claude Admin API endpoint `GET /v1/organizations/external_storage` lists the buckets registered for Enterprise Frontier Safeguards (EFS), which the API calls External Storage. It accepts a `user_profile_ids[]` parameter holding up to 10 IDs.

The values are your customers' user profile IDs, which look like `uprof_011CZkZCu8hGbp5mYRQgUmz9`. If you need to check 25 customers, split their IDs across three calls so that no single filter holds more than 10.